**Q: I never touched the effort setting in Claude Code. A colleague says that means I get moved to a new default with Opus 4.7. Is she right?**

She is. Anthropic set the default effort level for Claude Opus 4.7 in Claude Code to `xhigh`, and its April 16, 2026 article said existing users who had not manually set an effort level would be upgraded to `xhigh` automatically. You can still adjust effort manually. `xhigh` was a new level at that release, sitting between `high` and `max`, and Anthropic says it gives users more control over the tradeoff between reasoning and latency on hard problems. Anthropic chose it as the default because it believes it is the best setting for most coding tasks.